The in-context arm of Anthropic's data-file test placed a 1,862-row slice of a public liquor-sales CSV directly in the prompt and asked 25 aggregate questions about it. On August 19, 2026, Claude Sonnet 5 got 6, 7, and 7 correct in three runs, or about 7 of 25, under exact-match grading against ground truth computed by pandas. Thinking was disabled because this arm cannot complete at the default. Output was capped at 4,000 tokens, and prompt caching was not used.